**Q: Small AWS requests from Claude Tag go through, big ones to a non-S3 service fail with `injection failed`. Size limit?**

Yes, when the request has no content hash. If a request through a federated AWS connection lacks an `x-amz-content-sha256` header, Agent Proxy hashes the body before signing and refuses a body over 1 MB (1,048,576 bytes). The AWS CLI and SDKs add that header for S3 but usually not for other services. You have three fixes. Keep the body under 1 MB; upload large data to S3 and pass a reference instead; or have Claude send the request, for example with `curl`, with the header set to the hex SHA-256 of the body:

```
x-amz-content-sha256: <hex SHA-256 of the body>
```